**Q: Agent Battle env vars: export them first, then start Claude Code. Correct?**

Correct. The README for Anthropic's Agent Battle workshop says the variables must be exported before launching Claude Code so that it inherits them. There are three:

```bash
export ANTHROPIC_API_KEY="sk-ant-..."
export PARTICIPANT="<your-unique-name>"
export MINECRAFT_EULA=accept
```

`ANTHROPIC_API_KEY` is optional if your environment has OAuth or workload-identity SDK auth. `PARTICIPANT` is your unique name. Setting `MINECRAFT_EULA=accept` means you have read the EULA at https://www.minecraft.net/eula and agree to it.

The README notes one exception for the key. If your Claude Code normally uses subscription auth and the workshop key confuses it, launch Claude Code first, then export the key afterward for `my_agent.py`.